An EV-charging network runs staging and production differently: one was provisioned by hand and the other automatically. A new hire asks whether refreshing a certificate means registering a new signing authority with Anthropic in either one. Both environments use MCP tunnels on Claude Platform (research preview) through the Anthropic Helm chart, and in both the existing certificate authority (CA) stays.

With programmatic access (Workload Identity Federation), the `-cert-renew` CronJob signs the new server certificate locally, using the CA already stored in the Secret. It makes no API calls and needs only the Kubernetes RBAC that the chart grants. Without programmatic access, the operator signs with the `data/ca.crt` and `data/ca.key` files kept from installation, which must not be regenerated, and updates the certificate Secret.

Either way, the tunnel's proxy hot-reloads the new certificate from the Secret mount.